**When an MCP resource is missing from @-mention suggestions in Claude Code**

A resource from an MCP (Model Context Protocol) server may be readable by URI and yet never appear among @-mention suggestions or in the output of the resource list tool. Claude Code 2.1.281, released September 23, 2026, made this the intended behavior for one category, which both lists now pass over: MCP Apps UI resources.